`NO_PROXY` in Claude Code managed settings is the second-choice fix when the single proxy used by the Claude Desktop on 3P agent (the Claude Code engine) doesn't suit every host. The preferred fix is to let the proxy carry both internal and public traffic, which needs no other configuration. Otherwise, list the domains that must connect directly using leading-dot suffixes, and accept that everything unlisted goes to the proxy.

```json
{
  "env": {
    "NO_PROXY": "localhost,127.0.0.1,::1,.example.corp"
  },
  "parentSettingsBehavior": "merge"
}
```

Include `parentSettingsBehavior` in a device's first managed settings, and leave it unchanged in existing ones. The managed value takes precedence in Claude Desktop 1.44121.1 or later.